Setting a budget on a session, pinning the location where inference runs, having skills load automatically from GitHub and using the advisor tool are four capabilities that the Anthropic CLI (`ant`) picked up on the same day, 2026-08-06. The release that brought support for all of them was numbered 1.22.0.